**Q: I'm assuming the VideoDB plugin for Claude only reads my videos and can't change or remove anything. Is that correct?**

No, that assumption is mistaken. According to the VideoDB plugin's listing in the Claude marketplace, the VideoDB server takes several actions beyond reading. It uploads media, creates shareable playback/download links, switches collections between public and private, and sends webhook alerts and feedback. The listing also states that the server can permanently delete media, collections and analysis data. Two of those abilities bear directly on your question: the server can change whether a collection is public or private, and the deletion it can perform is described as permanent.